**Briefing: What the Sybill Plugin Offers a Sales Team Using Claude**

*What it is.* Sybill appears among the plugins in the Claude marketplace on claude.com. Its purpose is to let people put questions to AI about their pipeline, their deals and their sales calls. In the words of its listing, it is "the context layer for your revenue org."

*What it is for.* Four uses of Sybill with Claude are named in the marketplace listing. The first is surfacing action items from calls. The second is identifying at-risk deals. The third is preparing for meetings with the full conversation history. The fourth is spotting patterns across a team's interactions.

*What it provides.* The plugin gives Claude five tools:

- `ask_sybill`
- `list_conversations`
- `get_conversation`
- `list_deals`
- `get_deal`

Two of the tool names refer to conversations and two refer to deals, and each pair has one name beginning with `list_` and one beginning with `get_`. The fifth, `ask_sybill`, carries the product's name.

*Whose claims these are.* The "context layer" description and the four uses come from Sybill's own marketplace listing, so they state what Sybill says its plugin lets a revenue team do with Claude.